To let Claude open web pages, click on them and read their contents from Claude Code, you can connect a local Model Context Protocol (MCP) server that supplies a browser. No account is needed for this one. The prerequisite is Node.js, version 18 or later, since the server is launched with `npx`. The server in question is the Playwright MCP server.